**Q: I assumed Claude Tag only connects to engineering tools. Is there anything for our sales team's stack?**

Claude Tag isn't limited to engineering tools. It has connection guides for three go-to-market services: HubSpot, Salesforce and Gong. An admin follows the guide for each one (Connect HubSpot, Connect Salesforce or Connect Gong) to create the credential as a dedicated identity, fill in the connect form, and set the **Allowed websites** value, which is the URL to allow. Don't connect a salesperson's personal login. Anyone in a channel where the connector applies can use it through Claude, so everything that account can reach is available to every member of those channels.